A craft brewery's batch-planning tool has a newer agent setup ready, and its developer wants the old one gone. Three fermentation plans are still being worked out on it, though.

In Claude Managed Agents, that setup is an environment, the configuration (such as its networking rules) that each session names when it is created. Deleting is ruled out here, because an environment can be deleted only if no sessions reference it. Archiving is the operation that fits: the environment turns read-only, while sessions that already use it carry on running. With the Claude PHP SDK, where these calls live under the `beta` namespace, it takes one line:

```php
$client->beta->environments->archive($environment->id);
```

The brewery's three plans continue undisturbed, and the retired environment stays locked against changes.